An IT engineer at a publishing house is preparing a nightly job that keeps the company's Plugin settings in line with a spreadsheet. She has to ask the security team for a credential and needs to know exactly what to request.

Her job will call the Set Plugin Installation Setting endpoint of the Claude Plugins API, `POST /v1/organizations/plugins/{plugin_id}/installation_settings/{target}`, which writes an organization-owned Plugin's installation setting. The credential that this endpoint accepts is an Admin API key with the `write:plugins` scope, so her request should name both the key type and the scope. The key travels as a bearer token in a header:

```bash
-H "Authorization: Bearer $ANTHROPIC_API_KEY"
```

The key is useful only if the publishing house is a Claude Enterprise organization without HIPAA readiness enabled, because the Plugins API is not available otherwise.